A setting that spans demographics, cultures and income levels offers both a good environment for training models and a problem that is worth solving for nearly everyone. The kitchen is such a setting, and Anthropic's case study gives this as the reason two co-founders chose it. Nicole Maffeo and Eliot Horowitz made that choice for Gambit Robotics, whose Claude-powered device guides home cooks through recipes.